"Where do I even start?" asks Helen, a grant writer who wants Claude to take on a full piece of work for the first time. Anthropic's on-demand webinar "Cowork Workshop: Foundations" covers this starting point for Cowork, the mode of Claude that goes beyond chat to delegate real, multi-step work.

According to the webinar, handing Cowork a first task involves four things:

1. Installing the desktop app.
2. Pointing Claude at a working folder.
3. Connecting your tools.
4. Delegating a piece of work end-to-end.

The first three items are setup, and the fourth is the handoff itself. For Helen, that means installing the app, choosing the folder for her grant materials, connecting the tools she uses, and then delegating one complete job. The one-hour webinar follows this route from setup to a finished deliverable.